To locate which thinking block the Claude API rejected after a failed prefix check, read the start of the 400 `invalid_request_error` message. It points to the first failing block by its place in the request's messages and content. The text has this form:

```text
messages.{i}.content.{j}: Invalid `signature` in `thinking` block. The block is bound to a different conversation. Remove the block, or set `thinking.block_binding.prefix_mismatch_behavior` to "drop_block".
```

That wording identifies the "thinking block bound to a different conversation" error.